**Q: Strange bug. Claude wrote a CSV with the code execution tool, the turn paused, I resumed it from my own loop, and the file no longer exists. Where did it go?**

Your resume request probably left out the container ID. Code execution on the Claude API runs in a sandboxed container, and the response reports it in `container`. When you resume a response with `stop_reason: "pause_turn"` and omit the ID, the resumed turn runs in a new container, so files written before the pause are gone. Store the last `container.id` you received and pass it as the `container` parameter on the resume and on every later request. Hold on to that ID even when a later response has no `container`.